An engineering manager, Ines, wants a dependency review to run every morning without depending on anyone's laptop. It works when she sets it up in Claude Code, but a teammate's session has no such tool.

The feature is cloud scheduled tasks, formerly called routines: scheduled and triggered Claude Code runs hosted in the cloud. Claude Code manages them through the `RemoteTrigger` tool, which backs the `/schedule` command and has an input type in the TypeScript Agent SDK.

Ines has three conditions to check for her teammate. First, `RemoteTrigger` is available only when the session is authenticated with a claude.ai account on a plan that has cloud scheduled tasks enabled. Second, it is absent when the organization's `allow_remote_sessions` policy is off. Third, on Claude Code v2.1.227 or later, it is also absent when an Owner has turned off scheduled tasks for the organization.